**Recipe: a Managed Agents worker on a host that accepts no inbound traffic**

*Problem.* You self-host Claude Managed Agents (beta) on a server that can make outbound requests but has no public endpoint.

*Solution.* Run an always-on worker, a long-lived process that keeps polling the work queue. It sends only outbound HTTPS requests, so Anthropic never has to reach your host. The `ant` CLI and the Python, TypeScript and Go SDK workers all offer this mode. This recipe uses the Python SDK.

First, prepare the working directory, which must exist before the worker starts. On a fresh server, create `/workspace` and let the worker's user write to it. If you rehearse on macOS, whose read-only root volume prevents `mkdir` from creating `/workspace`, create `~/workspace` and use its full path.

Next, set `ANTHROPIC_ENVIRONMENT_KEY` and `ANTHROPIC_ENVIRONMENT_ID`, and run:

```python
import asyncio
import os
from anthropic import AsyncAnthropic
from anthropic.lib.environments import EnvironmentWorker


async def main() -> None:
    environment_key = os.environ["ANTHROPIC_ENVIRONMENT_KEY"]
    async with AsyncAnthropic(auth_token=environment_key) as client:
        worker = EnvironmentWorker(
            client,
            environment_id=os.environ["ANTHROPIC_ENVIRONMENT_ID"],
            environment_key=environment_key,
            workdir="/workspace",
        )
        await worker.run()


asyncio.run(main())
```

The client authenticates with the environment key. This short version has no shutdown handling. For real use, wrap `worker.run()` in a task and cancel it on `SIGINT` and `SIGTERM`, so the worker can stop its current item and upload changed memory files.

*Variation.* Where sessions run is a separate decision. If they need a fresh filesystem, resource limits or their own network controls, use sandbox per session, where a poller launches a new sandbox for each session it claims. The CLI and SDK workers both support it, and Kubernetes users have a Helm chart.